**When destroying a Terraform resource doesn't cut off workspace access**

Two cases in the Anthropic Terraform provider leave something in place after `terraform destroy`. A federation rule with `applies_to_all_workspaces = true` is still enabled in a workspace once its per-workspace resource is gone, although other rules would be disabled there; that resource is `anthropic_federation_rule_workspace`. A service account in the default workspace isn't removed and just drops back to the `workspace_user` role, whereas any other workspace loses the account; that resource is `anthropic_workspace_service_account`.